# Choosing where to ask Claude Tag: team channel, your own channel, or DM

Claude Tag is Claude working in Slack. The place where you start a request determines what Claude can reach, what it remembers, who sees the work and who pays.

| | Team channel | Your own channel | One-to-one DM |
| :- | :- | :- | :- |
| Tools Claude uses | Connections an admin set for the channel | Connections an admin set for the channel | Your claude.ai connectors |
| Memory | Channel memory, built by the team | Channel memory, built by you | Outside channel and workspace memory |
| Audience | All channel members | You and anyone you invite | Only you |
| Billed to | The organization | The organization | Your seat |

**Should teammates watch and steer the work?** Use a team channel.

**Is the work yours, but something a colleague might take over?** Create a channel whose only members are you and Claude. It behaves like a team channel and suits your own questions, digests and follow-ups.

**Is it a personal task on your own connectors, or does it involve data that shouldn't run through a shared channel connection?** Use a one-to-one DM.

**Do you want a private answer about a public channel?** Ask in a DM and name the channel:

```text
summarize the last week of #product-feedback
```

The DM keeps the answer to you but does not extend Claude's reach, since its Slack search covers the workspace's public channels equally from a DM and from a channel. Channels that include guests are the exception, because workspace search is unavailable in them.

**Would several surfaces work?** Pick a channel. Claude can draw on that work in later threads, and teammates can find it, redirect it or build on it.